**Q: How many agents does Spotify's Niklas Gustavsson run at once?**

Five, by his own account. Gustavsson, Spotify's Chief Architect and VP of Engineering, said in his Office Hours interview with Boris Cherny, the creator of Claude Code at Anthropic: "Now I find myself having five agents working in the background." The agents here are AI coding tools that carry out work in the background while he does other things. He also said that his way of interacting with them is very different from the way he was working a year or two before the interview. The number describes his personal practice at the time of the conversation. He gave it while answering Cherny's question about advice for engineers who have been doing engineering work for a while.